A platform searching its Compliance API Activity Feed for Access Transparency records about safety data stored in a bucket will come up empty on Claude Platform. At present that kind of record doesn't exist there. For a platform serving customers with Enterprise Frontier Safeguards (EFS), the consequence is that no such record accompanies its customers' Sealed Safety Data.